**How much prompt rewriting does a model upgrade need?**

A developer with working Claude Opus 5.5 prompts keeps them and watches how the new model behaves. An edit is warranted once a documented behavior actually shows up, for example a coding agent calling tools before it states its plan. When the prompts date from before Opus 5.5, the Opus 5.5 prompting guidance is the place to begin. This is Anthropic's advice for adopting Claude Opus 5.6, whose model ID is `claude-opus-5-6`.